A contractor has been asked to move a company's meeting assistant from Windows to a Linux server. The Windows code passes custom messages between participants using wide strings, and she wonders whether that string handling can stay as it is.

It has to change. The Zoom plugin's Linux guide, part of Anthropic's knowledge-work-plugins repository, names this as the key difference from Windows for the Zoom Video SDK command channel, the feature that exchanges custom data between participants in a session. On Linux, strings are `const char*` encoded as UTF-8. On Windows they are `const wchar_t*` wide strings. In the Linux example, messages are held in `std::string` and passed with `c_str()`, and the receiving handler takes a `const char*`:

```cpp
ZoomVideoSDKErrors err = m_cmdChannel->sendCommand(nullptr, command.c_str());

void OnCommandReceived(IZoomVideoSDKUser* sender, const char* command);
```